Members of a climbing gym chat with an assistant that manages class bookings. When an action is refused, the developer's prototype pastes the server's short code into the chat bubble, and it exits if the code isn't one of two known strings.

Both habits need changing. In Claude Managed Agents, the `reason_code` in an `auto` evaluation, such as `high_risk` or `indeterminate`, is meant for the client to branch on and keep in audit records. It is not wording for end users. Clients should also tolerate a `reason_code` or `evaluation.type` that they don't recognize.

```python
evaluation = event.get("evaluation") or {}
code = (evaluation.get("evaluated_permission") or {}).get("reason_code")
audit_log.append((evaluation.get("type"), code))
messages = {"high_risk": "I can't do that one."}
bubble = messages.get(code, "That step didn't go through.")
```

The Python handler stores the raw values, shows the gym's own sentence, and falls back to a default for anything new.